Local Model Context Protocol (MCP) servers arrive on an organization's machines the way editor extensions do: a user wants one and installs it. IT, security and platform administrators should therefore plan on the assumption that nobody asks them first. Their situation involves many machines, many users and servers installed without their involvement, so controls for local MCP servers have to work even when no request ever reached the administrator.